A compliance reviewer at a brokerage receives a pre-earnings report and wants to know where its supporting evidence lives and how it is arranged before she checks any figures.

If the report was built from the HTML template of the earnings-preview-beta skill, part of the S&P Global partner-built plugin in the anthropics/financial-services repository, the evidence sits in the "Appendix: Data Sources & Calculations". That table has four columns (Ref, Fact, Value, Source & Derivation) and six groups of rows, in this order: Quarterly Financials, Valuation, Transcript Claims, Estimates & Consensus, News & Analyst Commentary, and Stock Performance. The appendix states that every claim in the report is hyperlinked to its entry. Each group opens with a full-width header row:

```html
<tr><td colspan="4" class="appendix-group">Valuation</td></tr>
```

She can click a number in the body and land on its row.